Developers on Noor's platform team kept messaging her to ask how much money they had left this month. Their company routes Claude Code through the Claude apps gateway with a spend limit, and one developer had started tracking his own estimate in a notes file.

Claude Code 2.1.284 (September 28, 2026) added dollar amounts to the gateway spend limit shown in `/usage` and in the status line, for example "$271.40 / $500.00 spent this month". The amounts appear only when the gateway itself runs version 2.1.284 or later, so Noor's first step is to check the gateway's version.

The same release extended the status line data: `rate_limits.spend_limit` gained `used_usd`, `limit_usd` and `period`. A developer who works with that data can read the amount used, the limit and the period from those fields.